**Q: I'm new to all this. The Claude Code installer finished, but how can I tell whether it actually worked?**

Open a new terminal window and ask Claude Code for its version:

```bash
claude --version
```

A working installation prints a version number, such as `2.1.211 (Claude Code)`. If you see output of that kind, Claude Code is installed and your terminal can find it.

If the command fails with `command not found` or `not recognized`, verify your PATH, which is the list of folders that your terminal searches for programs. Any other error calls for troubleshooting the installation itself.